# Decision guide: choosing and registering a Claude Tag gateway audience

A Claude Tag custom gateway is identified by its audience, the value that every identity token sent to it carries in the `aud` claim. The README of `anthropics/claude-tag-wif-gateway-sample` sets out the rules behind the following questions.

**Can you make the connection yourself?** You can if you are an organization Owner or an admin with full Claude Tag management permission. Gateways are connected in Claude Tag admin settings without Anthropic's involvement. The feature, Federated cloud access, is in public beta according to the README.

**Is your address in the accepted form?** The audience is the gateway's public address, and it must meet each of these conditions:

- It begins with `https://`.
- The host name is in lowercase.
- It uses the standard port.
- It has no path, no query string and no trailing slash.

`https://gateway.example.com` qualifies. In the sample, the value goes in `config.yaml` under `audience`.

**Should you run the connection check?** After you register the address, the console runs a connection check unless you skip it, and skipping requires a recorded reason. Skipping does not relax the address rules: the console accepts only the form above in either case.

**How should your code compare the audience?** Use your library's audience check, as the sample does and as the Claude Tag documentation recommends. Raw text comparison is the method to avoid, because the claim travels as a JSON array with one element, which is standard JWT.